Sana writes scripts that clean up lab results containing protected health information (PHI), and she prefers the command line. Her hospital has Claude Enterprise with the HIPAA configuration applied, the organization setting that extends Anthropic's Business Associate Agreement (BAA) to local Claude Code and Cowork sessions.

Claude Code in the terminal suits her work. It is available to members whose seat includes Claude Code, so she first confirms that hers does. Under the HIPAA configuration, terminal sessions are covered by the BAA when two conditions both hold:

1. She signs in with her Claude Enterprise account.
2. Claude Code connects directly to Anthropic, not through a cloud provider or gateway.

If her machine were set up to route Claude Code through a cloud provider or an LLM gateway, the session would fall outside coverage, and she would need to keep PHI out of it.